Noor is debugging a Claude Code session in which helper agents launched helpers of their own. She can see each one's activity in her logs, but she has been sketching on paper who started whom.

Claude Code v2.1.310 and later record that link in OpenTelemetry events. Alongside `agent_id`, which identifies the subagent that raised an event, the `parent_agent_id` attribute holds the `agent_id` of the agent that spawned or last resumed that subagent. Noor rebuilds the chain by matching each event's `parent_agent_id` to another subagent's `agent_id`.

Two details affect her reading. The attribute is absent when the spawning or resuming agent is the main session, so a subagent event without it traces back to the main session. After a resume, the value names the agent that last resumed the subagent, which can differ from the original spawner. Metrics never carry this attribute.